# Comparing the files that `/create-docker-mcp-tunnel` generates

The mcp-tunnels plugin's `/create-docker-mcp-tunnel` command creates a deployment directory with `config` and `data` subdirectories for an Anthropic MCP tunnel. The credentials and certificates in it differ in purpose, lifetime and permissions.

| | CA (certificate authority) | Server certificate |
|---|---|---|
| Files | `data/ca.key`, `data/ca.crt` | `data/tls.key`, `data/tls.crt` |
| Key | RSA 2048 | RSA 2048 |
| Signed by | itself | the user's CA |
| Validity | 3650 days | 90 days |
| Subject | `/CN=mcp-tunnel-ca` | the tunnel domain as CN |
| Extensions | `basicConstraints=critical,CA:TRUE`, `keyUsage=critical,keyCertSign,cRLSign`, `subjectKeyIdentifier=hash` | `subjectAltName` for the domain and `*.<tunnel-domain>`, `authorityKeyIdentifier = keyid,issuer`, `extendedKeyUsage = serverAuth` |

The CA's extensions are passed with `-addext` so that it meets the tunnel's certificate requirements independent of local `openssl.cnf` defaults. The server certificate is used by mcp-proxy, Anthropic's proxy, to terminate the inner TLS handshake; mcp-proxy also validates upstream IPs and routes by hostname, while the cloudflared agent, sharing the proxy's network namespace, holds the outbound-only connection to the Anthropic tunnel edge.

Two sensitive files get opposite permission changes. The `.env` file, which holds `TUNNEL_DOMAIN` and `TUNNEL_TOKEN` and which Docker Compose auto-loads, is restricted with `chmod 600`. The server key is opened up with `chmod 644 data/tls.key`, a required step: OpenSSL leaves it at `0600`, but mcp-proxy runs as a non-root user and must read it.

Version control treats them alike. The `.gitignore` lists `.env` and `data/`, so the token, `tls.key` and `ca.key` are all excluded from commits.